# How to Deploy a claude-for-legal Managed-Agent Template

These steps apply to the templates in the `managed-agent-cookbooks` directory of Anthropic's repository anthropics/claude-for-legal.

**1. Read what ships with the template.** Each one includes a `steering-examples.json` and a per-agent README covering its security tier and handoffs.

**2. Check the manifest.** An `agent.yaml` file uses the real field names of `POST /v1/agents`, plus conveniences that the deploy script resolves:

```
system: {file: ../../<plugin>/agents/<agent>.md, append: "..."}
system: {text: "..."}
skills: [{from_plugin: ../../<plugin>}]
skills: [{path: ../../...}]
callable_agents: [{manifest: ./subagents/x.yaml}]
```

The `file` form becomes the inlined file contents plus the append, and the `text` form becomes a plain string. With `from_plugin`, every `skills/*` under that directory is uploaded. A `path` entry resolves to `skills: [{type: custom, skill_id: <uploaded-id>}]`, and a worker manifest resolves to `callable_agents: [{type: agent, id: <created-id>, version: latest}]`.

**3. Keep delegation to one level.** Multi-agent delegation through `callable_agents` is a research preview. An orchestrator may call workers, but those workers cannot call subagents of their own.

**4. Settle the header and retention first.** The repository states that everything these agents produce is attorney work product in a normal deployment. The headless append in every manifest tells the agent to prepend the work-product header from the user's plugin configuration, so confirm that header with your legal team before deploying. If the deployment processes material that should not be retained, review Anthropic's data retention settings and your own storage retention before turning it on.

**5. Run the script** from the `managed-agent-cookbooks` directory:

```
../scripts/deploy-managed-agent.sh <slug>
```

It uploads the skills, creates the leaf workers, and sends the resolved config to `POST /v1/agents`.